**Building a Zoom Team Chat bot that understands natural language**

A developer who wants a Zoom Team Chat bot to understand ordinary sentences, and to hand work on to other Zoom skills, can find a worked design in Anthropic's knowledge-work-plugins repository on GitHub. The design allows Claude or GPT to supply the language understanding. It belongs to the partner-built Zoom plugin, a Claude plugin for planning, building and debugging Zoom integrations, in the directory `partner-built/zoom-plugin`. Its title is "AI-Powered Team Chat Bot with LLM Integration".